Strict tool use on Claude Platform is what a developer gets by marking a tool with `strict: true`. It relies on the grammar pipeline that also serves structured outputs, the feature that makes Claude's response follow a JSON schema. Because the pipeline is shared, so is the qualified Zero Data Retention (ZDR) handling. The JSON schema alone is cached, for up to 24 hours since last use. Prompts and Claude's outputs are not stored, and restrictions apply to Covered Models.